**What Context7 does for AI coding assistants**

Context7, available as a plugin for Claude Code and maintained by Upstash, fetches current documentation and code examples directly from source repositories. Its plugin README presents this as a solution to what it calls a common problem with AI coding assistants: "outdated training data and hallucinated APIs." A hallucinated API is one that the assistant makes up. In the README's account, the fetched material takes the place of the stale knowledge that an assistant would otherwise depend on.